**Every so often I need to chase customers who haven't paid us. Our books are in Xero. Can Windsor.ai for Finance show me who owes and for how long?**

Yes, the Windsor.ai for Finance plugin for Claude has a command for this:

```
/overdue-invoices
```

It lists unpaid and overdue invoices by customer and by age, so you can see whose invoices are outstanding and how old they are. The invoices come from QuickBooks or Xero, which means your Xero books are supported. If Xero is not connected yet, the plugin's finance-get-started skill covers signing in to the Windsor.ai finance MCP server and connecting it.